`CMA_GIT__ALLOWED_HOSTNAMES` is the environment variable for `git.allowed_hostnames`, the setting that tells a self-hosted Claude Managed Agents server which Git hosts may hold a session's repositories. There is no default, and the server accepts no repositories while the setting is missing. Each entry is matched exactly: wildcards aren't available, and a hostname doesn't extend to its subdomains. An entry without a port allows port 443, while one that names a port, such as `git.example.com:8443`, allows just that port.